A site reliability engineer wants an assistant to investigate failures, but her log files are far too large to paste into a single request.

Anthropic's September 29, 2025 article on the Claude Agent SDK says an agent needs more than a prompt: it must be able to fetch and update its own context. One way is agentic search over the file system, which represents information that could be pulled into the model's context. When Claude encounters large files, like logs or user-uploaded files, it decides how to load them by using bash scripts like `grep` and `tail`. Anthropic concludes that an agent's folder and file structure becomes a form of context engineering. Its example email agent might keep previous conversations in a folder called 'Conversations' and search them when asked. The engineer can likewise arrange her logs in folders for the agent to search.